**Does it help to tell a Claude Managed Agents session up front what I want done, or is the `auto` verdict the same whatever I write?**

It can help. The `auto` permission policy has the server evaluate each tool call, and text in two places counts as your intent: `user.message` events and the description of a `user.define_outcome` event. Intent stated there can lead the server to allow a call that it would otherwise deny.

There are two limits to know. Some calls are evaluated as high-risk regardless of what that text says, and your client cannot override such a denial. End-user text that you relay in either place also counts as your intent, so use `always_ask` on tools that an untrusted end user should not run without review.